Marta wrote her own Kubernetes manifest for the pods that execute her studio's Claude coding sessions. On every rollout, the pods vanish about half a minute after the stop signal, before their cleanup has finished.

Her pods are runners in a Claude Code self-hosted environment (public beta, Team and Enterprise plans), and the manifest lacks a stop timeout, the time the supervisor waits after `SIGTERM` before killing the runner. Kubernetes defaults to 30 seconds, while a runner at default settings logs `This runner needs up to 80s` at startup. Without the setting, Kubernetes can stop the pod before the runner finishes.

She adds it to the pod spec:

```yaml
spec:
  terminationGracePeriodSeconds: 90
```

On Docker Compose, the same timeout has a different name on the service:

```yaml
stop_grace_period: 90s
```

On either platform, the value must be at least the time the runner logs.